**Q: I thought "environment inspection" just meant screenshots for computer use. My Claude agent only works with files and APIs, so can I skip it?**

Screenshots are only one form of it, and your agent needs it too. Environment inspection means letting Claude observe the results of its actions, and in practice it can look like any of these:

- Reading a file's contents before modifying it
- Taking screenshots after interacting with a user interface
- Checking API responses for the data that was expected
- Validating generated content against the requirements

For an agent that handles files and APIs, the first and third items apply directly. If it also generates content, add the fourth so that Claude verifies the output before calling the task complete.